**A checklist for services that compare the provider's address**

Before an identity provider for self-hosted Claude Managed Agents goes from HTTP to HTTPS (required when upgrading from 0.17.0 or earlier), ask what else compares its URL, because a forgotten deny rule lapses without notice. Give the HTTPS address to:

* Rules and grants in an authorization service that you run.
* Checks on agent tokens that read `actor_iss`.
* Checks on headers populated with `from: creator_issuer`.
* Checks on short-lived token callback requests that read `principal.issuer`.